The `portfolio-rebalance-review` skill in Anthropic's Claude for Financial Advisors plugin draws on two kinds of system. Performance comes from the connected portfolio platform, which may be Orion Connect, Addepar or Envestnet/Tamarac, while holdings and tax lots come from the custodian, Schwab. With that data the skill analyzes allocation drift against the IPS (investment policy statement) or model portfolio, maps the client to a model portfolio, and prepares a rebalance with tax-aware rebalance opportunities to consider. It also writes a rebalance rationale memo for the compliance file.